At the end of a project, a consultant is clearing out a client's Terraform configuration. One block defines a folder of instructions for Claude that was revised many times, and she wonders whether the earlier revisions will still exist once the block is destroyed.

They will not. The block is an `anthropic_skill` resource from the Anthropic Terraform provider, currently in public beta, and it manages a Claude skill: a directory of files with a `SKILL.md` at its root. Destroying the resource deletes the skill along with every published version. Replacing it has the same effect, and a replacement is triggered by changing `display_name` or by changing the `name` in `SKILL.md` together with its directory.

By default `deletion_protection` is `true`, so Terraform refuses to destroy or replace the skill until she sets it to `false` and applies that change.